**`/code-review` after Claude Code 2.1.328**

`/code-review` was narrowed in Claude Code 2.1.328 (November 19, 2026) to report only bugs and CLAUDE.md violations on most models. Reuse, simplification and efficiency cleanups were left to `/simplify`. The release also changed how results looked: on most models each finding was marked Important, Pre-existing or Nit, each summary ended with a suggested fix, and the list for a clean review read "Code review found no issues."